The phrase "refused the second sign-in", in Claude Desktop's notice about SFTP features being off in an SSH remote session, means that the host rejected the sign-in used for file transfer. One example cause is a user entering the same one-time code twice. If the refusal happens each time, use a sign-in method that needs no prompt, such as a key held by the SSH agent. The user should then quit and reopen Claude Desktop and start a new session.